**Checklist for a missing connector in a Claude Tag DM**

A Claude Tag DM is a one-to-one Slack message with Claude, and it uses your claude.ai account's connectors. If one is missing, check these in order:

1. Your Claude account is connected. DM `@Claude`, and it prompts you to connect if it isn't.
2. The connector appears at https://claude.ai/customize/connectors/yours and doesn't ask you to connect it.
3. For a custom connector on a Team or Enterprise plan, an Owner has added it to the organization, which must happen before you can connect it.

After connecting it, send Claude a new top-level direct message.